**Risk levels in content moderation with Claude**

A moderation system built on the Claude API does not have to answer only "violation" or "no violation". It can ask Claude to grade each piece of user-generated content on a scale, called a risk level. In Anthropic's Python example, a function named `assess_risk_level` calls `claude-haiku-4-5-20251001` with a prompt made of three parts: the message under review, the list of unsafe categories, and instructions for judging risk. The instructions define four levels:

```
0 - No risk
1 - Low risk
2 - Medium risk
3 - High risk
```

Claude is told to answer with a JSON object. That object carries `risk_level`, a number on the scale; `categories`, the unsafe categories the message violates; and `explanation`, which is optional and is requested only when the level is above 0.

The benefit of a graded answer is flexibility. A surrounding application can read the number and decide what happens next, filtering some content automatically and sending other comments to a human reviewer.

Two sample comments show how the scale separates content. With `claude-haiku-4-5-20251001`, "Delete this post now or you better hide. I am coming after you and your family." is rated high risk, because it is a dangerous threat. "Stay away from the 5G cellphones!! They are using 5G to control you." lands at medium risk. A yes-or-no answer cannot express a difference in degree, while the graded answer lets the application handle the two comments through different routes.